**"Control plane" and "data plane" as Managed Agents terms**

*Control plane*, in Claude Managed Agents, refers to creating and updating agents and environments. The recommended setup assigns it to the `ant` CLI, which syncs version-controlled definition files through `ant apply`. *Data plane* refers to running sessions with the stored agent ID, and the application's own code owns it. In a Ruby project that follows this split, the application calls `client.beta.sessions.create`, while create and update work for agents and environments stays with the CLI.